`--append-system-prompt` and `--system-prompt` are two Claude Code CLI flags for customizing the system prompt. The first adds your instructions while keeping Claude Code's default behavior. The second fully replaces the default prompt, and a run with a replaced prompt also starts without the git status snapshot.

```bash
claude -p "What does the auth module do?" \
  --append-system-prompt "You are a security engineer. Review for vulnerabilities."
```